Allowing `Get*` and `List*` in an IAM policy on Claude Platform on AWS gives no access to the Safety Cases API, the API for reviewing messages that automated safety monitoring flagged. Denying those wildcards does not block it either. The four actions involved begin with `Reveal` or `RespondTo`: `RevealAccountComplianceReviewCases`, `RevealAccountComplianceReviewNotices`, `RevealAccountComplianceReviewItem`, and `RespondToAccountComplianceReviewCase`. The single managed policy that includes them is `AnthropicFullAccess`.